**Can I drop a late result into the system prompt?**

*My async job on the Claude API finishes long after the call. It comes from my own backend, so I figured I'd trust it and append it to `system`.*

Keep it in a `tool_result` block. Tool output doesn't belong in `system` prompts or in plain user `text` blocks.

The trust assumption needs revising too. With async tools, all tool output counts as untrusted. That covers first results, late results (those that arrive later in the conversation than the call), and the output of every other tool while a call is running. Even output from your own backend can carry text from outside your control, such as a ticket or a build log. This practice lowers the injection risk but doesn't remove it.